**Dynamic UI styling in XAF**

Controlling `Visibility`, `Enabled`, `FontStyle`, `BackColor`, or `FontColor` on UI elements in a DevExpress eXpressApp Framework (XAF) application is done with `AppearanceAttribute`. That topic, along with `AppearanceItemType`, falls under the Conditional Appearance module for styling the UI dynamically. In the Claude marketplace plugin Dx Xaf, the skill devoted to this module is named `devexpress-xaf-appearance`.